**I never touched the summary, yet I get `messages.0.content.0.compaction.citations: Extra inputs are not permitted`. I save blocks with `model_dump()` in Python.**

Your serializer changed the block. In on-demand compaction (Claude API beta `compact-2026-09-04`), the signed `compaction` block has to go back exactly as it was returned, and fields the API never sent trigger a 400 validation error. A plain `model_dump()` adds `citations: null` and `text: null`. Use `client.beta.messages`, or, if you call `client.messages` and serialize blocks yourself, use one of these:

```python
block.to_dict()
block.model_dump(exclude_none=True)
```

Altering existing fields fails too. A changed `signature` or `content` returns a 400 with `compaction_signature_invalid` or `compaction_content_mismatch`. The remedy is the same: resend the original block, signature included.